**Looking up one known session by UUID**

When an application already has a session's UUID and wants only that session's metadata, a scan of the whole project directory is unnecessary. The TypeScript Agent SDK offers `getSessionInfo()` for this case. A session that cannot be found produces `undefined` in place of the `SDKSessionInfo` metadata object, so the result needs a check. Pass `options.dir` to name the project directory; leave it out and every project directory is searched.

```typescript
import { getSessionInfo } from "@anthropic-ai/claude-agent-sdk";

async function title(sessionId: string) {
  const info = await getSessionInfo(sessionId, { dir: "/path/to/project" });
  return info ? info.summary : "Session not found";
}
```